A data-cleaning agent for a retail analytics product worked on Monday and failed on Thursday. The team edits its sandbox setup several times a week, changing package lists and permitted hosts, and now nobody can say which settings Monday's run had.

In Claude Managed Agents (beta), that setup is an environment, and environments are not versioned. A session references its environment by ID, with no environment version to point back to. Developers who update an environment frequently should keep their own record of the changes, so they can tell which configuration each session used.

For this team, the record could be a simple log in its own repository. Each entry would hold the time of the change, the environment ID and the full configuration, including `packages` and `networking`. Comparing a session's start time with the log then shows which settings were in place.